**What to write down before running a staircase walk**

The staircase walk, a stepwise search over Claude model tiers and effort levels, relies on two measured regularities. First, cost goes up with effort inside a tier, which appeared in every row of both measured programs. Second, quality goes up with tier at fixed effort, which held in every measured pair. The search plan should name the second one as its load-bearing assumption. Where it bends, the walk prunes the wrong cells, and catching that is part of why the registered confirm exists.